**How to Turn On Skills in Claude on the Web or Desktop**

Skills are folders of instructions, scripts, and resources that Claude loads for specialized tasks. Every Claude plan includes them, but there is one prerequisite: the Code execution and file creation capability must be enabled, since Skills depend on Claude's secure sandboxed computing environment to function.

These steps apply to Claude on the web and in the desktop app:

1. Click your name in the lower left corner, then go to **Settings > Capabilities**.
2. Check that **Code execution and file creation** is toggled on. Members of Team and Enterprise plans will not see this toggle, because an organization Owner controls it in Organization settings. Those members continue straight to step 3.
3. In the left sidebar, open **Customize > Skills**.
4. Click a skill to open its page, and use the switch at the top to turn it on or off.

**Organization plans**

The two organization plans start from different positions. On Team plans, the feature is enabled by default at the organization level. On Enterprise plans, organization Owners need to make sure that both Code execution and Skills are enabled in Organization settings before individual members can access them.

**After setup**

Customize > Skills shows every Skill available to you. Anthropic's built-in Skills appear there together with any custom Skills you have uploaded. You can also change your skills later, either by editing them manually or by asking Claude in a chat to edit one, in which case Claude updates the skill's files for you.